**A replay that yields no diagnosis**

A preserved-thinking replay can finish without revealing anything about the harness when the credentials are wrong. On Claude models such as Claude Haiku 5.5, the replay is meant to show which history edits invalidate thinking blocks, but the Claude API does not diagnose a capture that a different organization sends back. Before running `drop_block_probe.py`, the Python replay script, pick a key belonging to the organization that made the capture, preferably a dedicated key or workspace there.